**What happens to a Safety Case if we never respond? And are those business days?**

They're calendar days. If Anthropic gets no valid response within 7 calendar days of the case's `created_at`, Claude Platform's Safety Cases API (beta, part of the Compliance API) shows the case with `status.type` set to `closed` and `status.reason.type` set to `window_ended`. The condition is a valid response, so an invalid one leads to the same result.

Two other reasons are documented. `responded` means Anthropic has your response. `ended_by_anthropic` means Anthropic ended the Safety Case before the 7 days were up. Anthropic can add close reasons, so accept values you don't know.